**Q: All those "verifying..." and "completed successfully" messages seem chatty. Why does Anthropic's prior-auth-review-skill bother with them?**

The skill, in the anthropics/healthcare repository, requires a notification before and after each MCP or WebFetch call and states its reasons. According to the skill, the messages provide an audit trail of all data sources consulted during a prior authorization review and demonstrate the thoroughness of the review process. It also says they make AI decision-making transparent and explainable, help users understand what information drives the recommendations, and highlight the capabilities of the MCP connectors. The skill tells Claude to keep the notifications concise and informative while always including a brief summary of findings.